**I assumed a Claude Code subagent reuses my main conversation's prompt cache, since it's spawned from there. Does it? And does calling one damage my cache?**

No on both counts. A subagent begins a separate conversation with its own system prompt and tool set. Prompt caching matches the prefix (the start of a request) exactly, and the subagent's prefix differs from the parent's, so its first request doesn't read the parent's cache. Over its own turns, the subagent warms a cache of its own.

Your main conversation loses nothing. Seen from the parent's side, the subagent's call and its result are appended to the end of the conversation, which leaves the parent's prefix intact and its cache unaffected.